**Disabling thinking is model-specific**

Turning thinking off on a Claude model follows no single rule across the Claude API. Whether it can be done at all varies from model to model, and so does the set of effort levels at which it is possible (effort being the setting that guides thinking depth). Before building a request path that relies on thinking being off, check the thinking types supported by the exact model in use; Anthropic documents these model by model.